Before a customer has a 6-digit PIN to share in a Zoom Cobrowse SDK session, four steps happen: the CDN script loads `ZoomCobrowseSDK`, `ZoomCobrowseSDK.init(settings, callback)` runs, the developer's server supplies a role_type=1 JWT, and the page starts the session with it. The PIN arrives through `pincode_updated`. Once the agent joins, `agent_joined` fires and real-time synchronization starts, lasting until `session.end()` is called or the agent leaves. The zoom-cobrowse-sdk skill in the partner-built Zoom plugin of anthropics/knowledge-work-plugins calls this sequence the customer flow.

```javascript
session.start({ sdkToken });
```